**Q: I passed a shared folder to Claude Code with `--add-dir`. It has a `CLAUDE.md`, so those instructions get picked up automatically, don't they?**

They don't by default. Directories added with `--add-dir` do not load memory files unless you opt in. Set the environment variable `CLAUDE_CODE_ADDITIONAL_DIRECTORIES_CLAUDE_MD` to `1` before launching Claude Code with `--add-dir`:

```bash
export CLAUDE_CODE_ADDITIONAL_DIRECTORIES_CLAUDE_MD=1
```

With the variable on, Claude Code loads these memory files from the additional directories: `CLAUDE.md`, `.claude/CLAUDE.md`, `.claude/rules/*.md`, and `CLAUDE.local.md`. That list includes the rules files and the local file along with the main `CLAUDE.md`.